The clinical-trial-protocol-skill, from Anthropic's life-sciences repository, states in its description when it should be used. The listed trigger phrases are "Create a clinical trial protocol", "Generate protocol for [device/drug]", "Help me design a clinical study" and "Research similar trials for [intervention]", where the bracketed parts stand for the user's own device, drug or intervention. The description adds one further case: the skill also applies when developing FDA submission documentation for investigational products.